`/scaffold-commerce-agent`, from the commerce-builder plugin in `anthropics/commerce-agents`, describes shell shapes besides the streaming service. A buffered shell returns one turn's events in a single response, leaving out the `ui_partial` events. The console prints each `ui` event as a labeled block. A scheduled shell follows `run_morning_digest.py`. Two runtime paths have their own starting points: the Agent SDK path uses the role's `make_options`, and the Managed Agents path uses the role's `managed-agents/` directory together with `scripts/deploy_managed_agent.sh`.